`OTEL_LOG_TOOL_DETAILS=1` tells Claude Code to include tool input arguments and parameters in its OpenTelemetry export, which omits them by default. The data travels only to the OTel endpoint you configure, never to Anthropic. Arguments may still hold sensitive values, so configure the telemetry backend to filter or redact these attributes as needed. In sessions that Claude Desktop owns, tool events name its in-process servers and their tools even while the flag is off.